The `investigation-summary` skill, which drafts audience-specific summaries of privileged investigation memos in the `employment-legal` plugin of Anthropic's claude-for-legal repository, sets an explicit restriction on its HR version. Its instructions state: "HR summaries must not include attorney mental impressions, credibility methodology, or legal exposure analysis." All three categories of material are to be left out when the chosen audience is `hr`.